**When I send a bug to engineers, I assume the instructions for recreating it matter more to them than anything else in the brief. Does Anthropic's support plugin agree?**

It does. The customer-escalation skill in Anthropic's customer-support plugin says reproduction steps, the instructions that let someone else trigger the same bug, are "the #1 thing engineering needs," and its best practices tell you to include them in bug escalations. The skill also describes what good steps look like. They begin from a clean, described starting state, use exact inputs, dates and IDs, note the environment such as browser and OS, and say whether the bug is always reproducible or intermittent.